A single revision of the Model Context Protocol (MCP) specification can introduce a new feature and deprecate the old one it replaces. What is not allowed is pointing implementers toward a successor that is not yet Active in the revision where the deprecation takes effect. This rule applies whenever a deprecation Specification Enhancement Proposal (SEP) names a replacement feature in its migration path.